**Where a `search_result` block can appear**

The Claude API's `search_result` block, which holds text that a developer retrieved and wants Claude to be able to cite, has two valid locations in a request. It can be part of a user message, for example next to a text block that asks a question. It can also be placed inside a tool result, which is the content an application returns to Claude after running a tool. Both placements serve retrieval-augmented generation (RAG) with citations.